Whether a developer has to write the retry after a rejected fallback credit depends on what sent the request. In a `limited` Claude Managed Agents cloud sandbox (beta), the Claude API answers a Messages API request that redeems a fallback credit with a 400 error. The available fixes are moving the call out of the sandbox or resending it with no credit. Two tools perform that second step by themselves: Claude Code and the Claude Agent SDK.